Access controls are one of four critical components of an AI governance framework listed in Anthropic's Enterprise AI Transformation Guide. They determine who can use an organization's AI systems and what data those people can access. The guide describes implementing them through role-based permissions, which are aligned with job responsibilities and with the sensitivity level of the information involved.